On 2026-04-21, a changelog entry reading "Initial charter" was recorded for a Model Context Protocol (MCP) working group that plans to define interceptors as a new MCP primitive. Interceptors come in two types, validators that inspect context and return pass/fail decisions and mutators that transform context payloads. The group whose charter carries that date is the MCP Interceptors Working Group.